The reply to a multi-call turn in the Claude API is one user message. When an assistant turn from Claude holds several `tool_use` blocks, each a request to run a tool, the application answers with one `tool_result` block per request. Each result copies its call's ID into `tool_use_id`. The rule applies whether the calls ran concurrently, sequentially or in a mix.

```json
{
  "role": "user",
  "content": [
    {"type": "tool_result", "tool_use_id": "toolu_01", "content": "New York: 45°F, clear skies"},
    {"type": "tool_result", "tool_use_id": "toolu_02", "content": "5:30 PM EST"}
  ]
}
```